A CSV that you uploaded and mounted into a Claude Managed Agents session is still there after the session is gone. What disappears with the session is the copy made for it at creation time, which has a different `file_id` and needs no cleanup from you. An application that uploads a new file for each session keeps every one of those originals until it removes them explicitly. The removal uses the ID from the upload response, not `session.resources[0].file_id`, and in TypeScript it is written `files.delete(uploaded.id)`.